**Q: I'm mocking the HTTP layer for tests of our Anthropic Rust SDK code and stubbed `PUT` and `PATCH` for the organization updates. Which of the two do they send?**

Neither. In the Anthropic Rust SDK, the `update` methods for federation rules, service accounts, organization users, workspaces, workspace rate limits and workspace members all send `POST` to the resource's ID path.

For example, `client.organization().workspaces().update(WorkspaceUpdateParams)` sends `POST /v1/organizations/workspaces/{workspace_id}`, and `client.organization().users().update(UserUpdateParams)` sends `POST /v1/organizations/users/{user_id}`.

Awaiting an update returns the resource's own type, so your stubs should produce the matching one: `FederationRule`, `ServiceAccount`, `OrganizationUser`, `Workspace`, `WorkspaceRateLimit` or `WorkspaceMember`.